List responses in the Claude Skills API have the shape `{ data, next_page }` when the `skills-2025-10-02` beta header is omitted; the beta's `{ data, has_more, next_page }` includes an extra `has_more`. The `limit` parameter accepts 1 to 1,000 and defaults to 20. Skill versions are listed newest first, the reverse of the beta's oldest-first order. A page cursor obtained from one shape is not valid on the other.